**Older usage in our Claude report seems sorted into context window classes differently from recent usage. Does that mean we were billed wrong?**

Billed amounts are not affected. The Claude API's legacy Messages usage report (`GET /v1/organizations/usage_report/messages`) assigns `context_window`, either `"0-200k"` or `"200k-1M"`, by comparing a request's prompt size with its model's own long-context boundary. Usage stored before that classification took effect may still be reported under its earlier value until it expires. Changing `bucket_width` will not correct it, because this applies at any width. There is also a fallback: where the report cannot determine a model's boundary, it uses 200k. If you are starting a new integration, use `GET /v1/organizations/analytics/usage` rather than this legacy endpoint.